Conformance and documentation are two in-scope areas of the MCP Apps Working Group, which maintains the official Model Context Protocol (MCP) extension for interactive user interfaces. Conformance means compatibility tests, app validation, and defining the conformance requirements for apps and for hosts. Documentation means API references, authoring guidance, host integration guidance, starter resources, and examples.